A data analyst wants to know exactly which queries feed the charts on her team's checkout overview page in Datadog. She listed the dashboards through the API, but the response had only brief summaries.

That is expected. The endpoint reference in the `datadog-api` skill of Anthropic's claude-tag-plugins repository says `GET /api/v1/dashboard` returns lightweight summaries under `dashboards[]`. The full JSON, including `widgets[]` with their queries, comes from `GET /api/v1/dashboard/{id}`. The ID is a short alpha string like `abc-def-ghi`. It is visible in the dashboard's URL and is not the title.

If she later builds her own, `POST /api/v1/dashboard` creates one. Its body has a title, a layout type of `ordered` or `free`, and the widgets:

```
{"title","layout_type":"ordered"|"free","widgets":[...]}
```